Aisha, a marketing writer, asks Claude in her team's channel to check the campaign brief stored in Google Drive, and Claude can't reach it. She falls back on downloading files and pasting their contents into the thread.

What she is missing is a connection. In Claude Tag, connections link a channel to tools the team already uses, such as GitHub, Google Drive, a CRM, or the team calendar. Whoever manages Claude Tag for the channel decides which tools the channel is connected to and sets them up. Aisha's step is therefore to ask that person to connect Google Drive to the marketing channel.

Once the connection exists, it works the same for everyone who asks in that channel. Her teammates get the same Google Drive reach through Claude that she does.